**Q: We're a small team running our first campaign, and the whole point is just getting our name known. What do we even measure?**

That is an awareness campaign, and the campaign-plan skill in Anthropic's marketing plugin lists five success metrics for it. Reach/impressions shows how many people saw the campaign. Brand mention volume captures the increase in brand conversations. Share of voice compares your mentions with your competitors' mentions. Direct traffic counts people coming to your site unprompted. Social follower growth measures audience building. Awareness is one of five campaign types for which the skill defines metrics, and the `/campaign-plan` command generates a full campaign brief that includes success metrics.